**Q: If I leave `track_progress: true` on for every trigger, Claude Code Action just ignores it where it doesn't apply, right?**

No. In Claude Code Action v1.0, using `track_progress: true` with an unsupported event causes an error. The input, which adds tracking comments that show progress, works only with eight GitHub events.

The four pull request events are `opened` (new PR created), `synchronize` (PR updated with new commits), `ready_for_review` (draft PR marked as ready) and `reopened` (previously closed PR reopened).

The four issue events are `opened` (new issue created), `edited` (title or body modified), `labeled` (label added) and `assigned` (issue assigned to a user).